# How to keep work across apps running behind a proxy with Claude IP allowlisting

This procedure is for organizations that use the Claude for M365 Office add-ins with Claude accounts, the Anthropic API (1P) configuration, and have IP allowlisting enabled for Claude. The work-across-apps feature depends on a WebSocket bridge at `bridge.claudeusercontent.com`. Anthropic tests each connection to that domain against the organization's Claude IP allowlist, using the address that the connection arrives from.

1. **Find the egress used for the core Claude domains.** Egress is the address through which your proxy sends traffic out. Look at the rules for `claude.ai`, which handles Anthropic OAuth sign-in and feature-flag evaluation, and for `api.anthropic.com`, which carries inference, file uploads, code-execution containers, each user's list of MCP connectors, and diagnostic traces.

2. **Route the bridge the same way.** Give `bridge.claudeusercontent.com` the same proxy egress as those two domains. In Zscaler that can mean the same app segment, and in Netskope the same steering policy.

3. **Use the fallback only if step 2 is impossible.** Identify the egress address that your proxy uses for the bridge domain and establish whether it is dedicated to your organization. A dedicated address can be added to the Claude IP allowlist. A shared egress range should stay off the list, since allowing it also admits other customers of the same proxy vendor.

4. **Test work across apps itself.** A working add-in doesn't prove that the routing is correct. When bridge traffic leaves from an address that isn't on the allowlist, work across apps stops while the remainder of the add-in carries on normally.